# Operating Claude Managed Agents from a terminal with the `ant` CLI

For developers who prefer files and a shell, the `ant` CLI covers much of the setup for Claude Managed Agents, which is in beta.

## Keep definitions in the repository

Write agents, environments and skills as files, commit them, and sync them:

```
ant apply
```

The command works with `claude-lock.json` and records the agent's ID there, so runtime code can load the ID and create sessions without creating a new agent each time. From then on, change the agent by editing its file and applying again. If the agent is updated some other way, the next `ant apply` refuses to run.

## Call the API directly

The CLI also drives the API from the shell. Two conveniences to know are the `--transform` option and `@file` inlining.

## Run a worker on your own machines

A self-hosted sandbox executes the agent's tools in your infrastructure or VPC. It is declared with `config: {type: "self_hosted"}` and uses `ANTHROPIC_ENVIRONMENT_KEY`. The worker for it can be started from the CLI:

```
ant beta:worker poll
```

`EnvironmentWorker.run()` is the SDK route to running that worker.

## Put credentials in a vault

Managed Agents has a dedicated store for credentials, called Vaults, which holds MCP auth as well as API keys for the CLIs and SDKs an agent uses. The available credential types are `mcp_oauth`, `static_bearer` and `environment_variable`. The last of these is substituted at egress and suits non-MCP APIs and CLIs. It doesn't fit self-hosted sandboxes, where a custom tool keeps the secret host-side.